While reviewing an agent's activity, a legal operations engineer sees that the pauses between progress checks on a research job vary in length. He wants to know what decides them.

The rule is in the `cocounsel-legal:deep-research` skill, part of the CoCounsel Legal plugin in the anthropics/claude-for-legal repository. While a Westlaw Deep Research run is neither complete nor failed, the skill tells Claude to read the `next_action_poll_backoff_ms` field of the status response, sleep for that duration, and then poll again. The value is in milliseconds. One adjustment applies: if `percent_complete` has not changed across two consecutive checks, Claude adds 5 seconds to the sleep. The waiting is done with a Bash `sleep`, and each check is this call:

```
legal_research_check_deep_research_status(conversation_id)
```

The pause therefore comes from the response itself, plus 5 seconds when the progress figure has stood still.